A quality assurance tester doubts that an AI assistant will respect her company's in-house way of doing things, and she wants an account that admits the problem. etoro, the trading and investing platform, gives one in Anthropic's case study. The company selected Claude Opus 4.6 and Claude Opus 4.8, working through Claude Code, to write most of its new mobile app in 2026. Its CEO, Yoni Assia, acknowledged that Claude is "sometimes confidently wrong about our own conventions." According to the case study, three things catch those slips before they ship: tests, code review, and staged rollouts. Code review at etoro has two parts, since code merges through human review and an automated review checks each pull request for gaps against the spec.